Students in a music teacher's custom lesson portal, built on a Zoom SDK, complain of three things: some cannot be heard, some show no picture, and the picture sometimes drops in quality. Her nephew, who built the portal, checks the troubleshooting table in the Zoom plugin's "SDK Logs & Troubleshooting" reference, in Anthropic's knowledge-work-plugins repository. It treats missing audio and missing video alike: the possible cause is a denied permission. For no audio, the app should request microphone permission before joining; for no video, it should request camera permission before joining.

Video that scales down has a different possible cause, a container that is too small. The table's solution is to ensure the container holding the video is at least 1280x720 for 720p.